**Q: I turned off some built-in plugins in Claude Code and now `/stickers` doesn't work, yet my custom spinner tips still appear. What's going on?**

Both results are expected. Claude Code 2.1.333 (November 30, 2026) changed these features to need their built-in plugins running: `/stickers`, `/radio`, the shipped spinner tips and words, example prompts and the tab title's mark. Tips from `spinnerTipsOverride` and words from `spinnerVerbs` are the exception and still show, which is why your custom tips remain.

To find the plugin that `/stickers` depends on, read the message you get when you run it. The same release changed the message for a command whose built-in plugin is off or not running so that it names the plugin as `/plugin` lists it.